"Try each idea on our sample set and tell me which ones save money." That was the instruction a property-management firm's lead developer gave a contractor tuning their tenant-email responder, which runs on the Claude API. Neither of them had asked what the trying itself would cost.

Testing is billed like any other traffic. During cost optimization on the Claude API, every run that exercises the model spends real API money. That includes the baseline run, which measures the responder before any change, and each lever's validation pass, which checks one change at a time.

Approval can take either of two forms. The contractor can state the expected cost and get explicit approval before each run, or the lead can approve one measurement budget that covers all of them. A lever whose possible savings would not repay the runs needed to validate it does not earn an eval cycle.